**Q: New to AWS here. Someone said I have to "apply" before Claude Code can use Claude models on Bedrock. How long is the wait, and does each developer apply?**

There is no waiting period, and it isn't per developer. Before an Anthropic model is invoked on Amazon Bedrock for the first time, use case details must be submitted, and this happens once per AWS account. Access is granted immediately after submission.

Make sure you have the right IAM permissions first. Then go to the Amazon Bedrock console at https://console.aws.amazon.com/bedrock/, open the **Model catalog**, select an Anthropic model, and complete the use case form. This step applies whether you then configure Claude Code with the login wizard or manually through environment variables.